Input tokens per minute (ITPM) and output tokens per minute (OTPM) are rate limits on the Claude API that sit beside requests per minute (RPM). Exceeding any one of the three returns HTTP 429 with error type `rate_limit_error`. ITPM counts the tokens going in and OTPM counts the tokens coming out, so a client can be within its request allowance and still be rate limited because of token volume.